**Does the Activity Feed log a plugin content scan only when the plugin comes out clean?**

No, the verdict has no bearing on it. For Claude Enterprise plugins, the Compliance API Activity Feed emits `claude_plugin_security_scan_completed` whenever a version's content scan ends with `status: completed`. The scan's `assessment`, meaning its result, can be anything, so the event alone doesn't tell you that the version can be served.

What decides the event is the final status. A scan that ends as `errored` emits nothing. If you need the outcome for a particular version, read its `content_scan` through the Plugins API rather than treating the feed as a full record of scans.